**Access review record: verification access for Anthropic linked cloud accounts**

*What is being approved?*
A link between a cloud account and an Anthropic organization. It has three parts. Someone identifies the AWS account, Google Cloud project or Azure subscription in Anthropic's Verification Portal. An admin of that cloud account grants verification access by running a short setup in the cloud. The link is then verified.

*What access does Anthropic receive?*

| Cloud | Access granted |
|---|---|
| AWS | A role named `AnthropicVerification`, permitted only to read its own definition |
| Google Cloud | Read-only access to the project's basic details and to its IAM policy |
| Microsoft Azure | The Reader role on the subscription |

*Does any of this reach beyond configuration?*
On Azure it does. The Reader role can view the subscription's resources and settings, and it can also view some data, such as logs. Reviewers of an Azure link should read that line before approving.

*Can the reviewer require a modified setup, such as another role name or a different scope?*
No. Verification looks for exactly the setup that the portal displays, so it has to be run as shown. It also has to be run in the account whose ID was entered in the portal.

*What else does the AWS flow ask?*
Once the 12-digit account ID is entered and **Next** is clicked, the portal asks **Which kind of AWS account is this?**

*Can the team undo the link on its own?*
It cannot. The company can neither unlink a linked cloud account itself nor move it to another Anthropic organization itself, so approval should name the intended organization.